**My friend and I are partners in a small shop. I believe the tax-season-organizer skill counts partners as owing self-employment tax, just like people who run a business solo. Do I have that right?**

Yes, you do. The calculation assumptions for the tax-season-organizer skill, which belongs to Anthropic's Small Business plugin, say that self-employment tax (SE tax) applies to three groups: sole proprietors, single-member LLCs, and partners. In the skill's formula, SE tax consists of Social Security and Medicare tax calculated from net profit. For partnerships specifically, the skill's table of business types notes that SE tax applies on earned income. The plugin does not provide tax advice, so have a qualified professional review how this applies to your shop.